An open file handle and a content type are the two pieces of information PHP code supplies when it uploads a CSV for a Claude Managed Agents session. The handle comes from `fopen` in read mode, and the type for a CSV is `'text/csv'`. The Claude PHP SDK bundles both with `FileParam::fromResource`, imported from `Anthropic\Core\FileParam`, and the upload itself is made on `$client->files`.

```php
use Anthropic\Core\FileParam;

$handle = fopen('data.csv', 'r');
$file = $client->files->upload(
    file: FileParam::fromResource($handle, contentType: 'text/csv'),
);
```

The returned object's `id` is what the session mount refers to later.